Files are retrieved individually by ID in Anthropic's Compliance API, so they never need paging. Many other resources arrive as lists. Local and remote sessions come newest first and session messages default to oldest first, while users, groups, group members, roles, role permissions, organizations, projects, and project attachments follow an endpoint-specific order. A client continues any of these lists by sending the returned `next_page` value as `page`, which is the page-token scheme.